**Q: I'm new to this and just want to poke at the commerce-agents shopping agent from my terminal before writing any code. Is there a way?**

The `shopping_agent_sdk` package, which runs that agent on the Claude Agent SDK, includes a console. Run `main.py` with no arguments to chat with the mock store, or add `--once` and a message to send a single request:

```bash
python shopping-agent/runtime-agent-sdk/main.py
python shopping-agent/runtime-agent-sdk/main.py --once "a light tent for two under $250"
```

The console prints four things: the agent's reply, each presentation payload (the data for a UI component to render) as JSON, the tools that were called, and the cost. You need credentials first, either `ANTHROPIC_API_KEY` or an already authenticated Claude Code installation.